# Pitfall: server tools that run twice after a Claude refusal

Fallback credit, a Claude Platform beta enabled by the header `fallback-credit-2026-07-01`, lets you retry a refused request on another model with a credit token taken from the refusal. Most retries redeem that token on the first try. Occasionally the API answers with a 400 error, and the application then sends a simpler retry so the user is not left without an answer.

The recommended sequence has three rungs:

1. The partial response, continued, with the token.
2. The original request, unchanged, with the token.
3. The original request without any token.

**The mistake.** A handler that always includes the third rung treats it as harmless. It has two costs. It surrenders the credit, so the request goes through at the normal price. And if the refused response had already run server tools, a retry with no token runs them again.

**The guard.** Inspect the refused response's content before queuing the tokenless attempt. Blocks of type `server_tool_use` or `mcp_tool_use` show that tools have run. In the Python SDK:

```python
# attempts is a list of (messages, token) pairs, tried in order
types = {block.type for block in response.content}
if types.isdisjoint({"server_tool_use", "mcp_tool_use"}):
    attempts.append((messages, None))
```

`isdisjoint` returns true only when neither block type appears, which is the case where the third rung is allowed.

**What happens instead.** When either type is present, the sequence ends after the token-bearing retries. If the API rejects those, the 400 error reaches your code. From there you can display the cost or ask the user before the tools run a second time.